A developer on a project-management tool has an AWS KMS key and wants to use it with one of the tool's workspaces on Claude Platform on AWS. She scans the Claude Console for a standalone keys page and finds none.

Customer-managed encryption keys (CMEK) are handled in **Encryption keys**, a section of the Data retention page at `platform.claude.com/data-controls/retention`. The dropdown menu at the top of that page determines what she sees, and the job has two stages:

1. With **Organization** selected in the dropdown, the Encryption keys section appears, and she registers the AWS KMS key there. Registration takes the Admin role.
2. She switches the same dropdown to the target workspace and picks the registered key under **Encryption key**, which attaches it.

This section goes through the AWS gateway, so her IAM policies also govern access.